**I'm new to this and making colored status badges. What states can a subagent's thread be in, and how does that relate to the session's own status?**

Plan for four badges. In Claude Managed Agents (beta), a `SessionThread` (the context-isolated event stream one agent runs in) has a `status` of `running`, `idle`, `rescheduling` or `terminated`. Rescheduling follows a retryable error. Termination happens when, for example, the thread was archived or hit an unrecoverable error.

The session's status is an aggregate of its threads' statuses. With five threads idle and one `running`, `session.status` is `running`. A dynamic workflow run that is running also keeps the session `running`, even while none of that run's threads is working, so the session badge can't always be traced to a busy thread.